**One set of steps, then a test, when fixing an MCP tunnel value**

Picking the wrong instructions is avoidable if you first find out where the install's server certificate came from. An install of a Claude Enterprise MCP tunnel has either a certificate that you supplied or one that the setup component issues, and only the matching steps are used to deploy the right domain or ID. Both routes lead to the same next action, which is to test the tunnel with a tool call. Research preview tunnels need release 3.0.0 or later for this.